An Anthropic-managed VM is the default place where a Claude Code cloud session runs its shell commands and file edits, and that VM is isolated. A cloud session is a Claude Code session that runs on cloud infrastructure. The exception is a session that your organization routes to a self-hosted environment. Such a session runs on your organization's own infrastructure, and isolation and network egress become your deployment's responsibility.